**Latency boundaries in an eval**

Latency boundaries define where an eval's timer starts and stops when it measures a Claude model's speed. The correct span is the final successful request and nothing else. Four things stay outside it: client-side retries, backoff sleeps between attempts, local queueing behind a semaphore, and post-processing. Total wall-clock time can be stored as a separate figure if it is useful. With looser boundaries, whichever variant ran into more transient errors appears slower.